**Claude API: fetch one specific version of a skill. Which endpoint?**

Get Skill Version, which is a GET request with two path parameters:

```
GET /v1/skills/{skill_id}/versions/{version}
```

Both placeholders in the URL have to be filled in. `skill_id` identifies the skill, and `version` identifies which of that skill's versions to retrieve. Without the final segment, the path becomes `/v1/skills/{skill_id}/versions`, where GET calls List Skill Versions and lists the skill's versions rather than retrieving a single one. The longer path is also the one that Delete Skill Version uses, so the HTTP method decides the outcome: GET retrieves the version, and DELETE deletes it.